**From "Yes" to "Yes (qualified)" on a cached request**

"Yes (qualified)" means that prompts and Claude's outputs aren't stored, but a bounded technical artifact is kept briefly. A cached `/v1/messages` request takes on a feature with that zero data retention (ZDR) rating, and no HIPAA eligibility, when it sends `diagnostics`. The artifact is a fingerprint of cryptographic hashes and token-count estimates for comparison with the next request, and the feature is cache diagnostics. Without it, only in-memory KV cache representations and hashes exist, promptly deleted once the cache time to live expires. That is prompt caching, a plain "Yes" for HIPAA readiness and for Legacy and Enterprise Frontier Safeguards (beta) ZDR.